Beatriz, an accountant who runs scripts on her firm's server, leaves her phone in another room. The server sends an approval prompt to it at login, and she keeps missing the window. She sets `ConnectTimeout` to 300 in `~/.ssh/config`, expecting five relaxed minutes, and still runs out of time.

`ConnectTimeout` is the value to increase when a Claude Desktop SSH connection times out, but this case has a fixed ceiling. If the remote machine itself waits at login for an approval on your phone, you have at most 75 seconds to approve, however high you set `ConnectTimeout`. Beatriz needs the phone at hand before she connects.

The situation differs when a jump host, an intermediate machine on the route, is the one waiting. There, `ConnectTimeout` should be more than 90 seconds plus the time that the jump host waits for the approval.